**List User Activity: request header and response rows**

List User Activity (`GET /v1/organizations/analytics/users`) is a beta Claude API endpoint that reports per-user activity for organizations on a Claude Enterprise plan. It requires an API key with the `read:analytics` scope. The endpoint accepts `anthropic-version`, an optional header whose value is a string. Its response holds a `data` array, and every element of that array is a `BetaAnalyticsUserActivity` row.

```bash
curl https://api.anthropic.com/v1/organizations/analytics/users \
    -H 'anthropic-version: 2026-10-21' \
    -H "Authorization: Bearer $ANTHROPIC_API_KEY"
```